**`Anthropic` and `AsyncAnthropic`: two classes, same shape**

`Anthropic` and `AsyncAnthropic` illustrate how the Anthropic Python SDK handles sync and async code: as separate classes with the same shape. `BetaFunctionTool` and `BetaAsyncFunctionTool` form another such pair. The repository's CLAUDE.md tells contributors not to write one function that checks `inspect.isawaitable` or a mode flag. Instead, they share the pure logic and write two thin wrappers around it.